Recent material should be given priority in the ordering of results when a user's question is time-sensitive. That is the ranking instruction Claude receives for such queries after searching connected tools like chat, email and cloud storage. It is listed among the notes of the search skill, which belongs to the enterprise-search plugin in Anthropic's GitHub repository anthropics/knowledge-work-plugins.